Adaeze had connected Claude Code to a dozen MCP servers, which supply extra tools to Claude. Their tool descriptions took up a large share of the context window, the space available for the conversation, before she had typed anything. She had been switching servers off by hand to make room.

Claude Code 2.1.7 (January 14, 2026) enabled MCP tool search auto mode by default for all users. When MCP tool descriptions exceeded 10% of the context window, they were automatically deferred and discovered through the MCPSearch tool instead of being loaded upfront. This reduced context usage for people with many MCP tools configured, and since it was the default, Adaeze had nothing to switch on.

Anyone who preferred upfront loading could disable the mode by adding `MCPSearch` to `disallowedTools` in their settings.